When an Enterprise Frontier Safeguards (EFS) bucket has no user profile ID, the string to hash gets shorter: the `<UserProfileId>` part and the colon in front of it disappear.

```
printf %s 'anthropic-efs:<OrganizationId>/<BucketName>' | sha256sum | cut -c1-20
```

The 20 characters printed are the CloudFormation template's `RoleDigest`, and in this case the Claude Console's value works too. A stack with a `UserProfileId` must compute it with printf from `anthropic-efs:<OrganizationId>:<UserProfileId>/<BucketName>`. Mac users without `sha256sum` substitute `shasum -a 256`. A different value leaves Anthropic unable to find the stack's roles.